# How to add a background monitor to a Claude Code plugin

A monitor is a shell command that Claude Code keeps running in the background on a plugin's behalf. The plugin manifest, `.claude-plugin/plugin.json`, declares monitors under `experimental.monitors`.

**1. Choose where the definitions go.** The key takes an inline array of entries or the path to a `.json` file. If the manifest omits the key, Claude Code loads `monitors/monitors.json` when that file exists.

**2. Fill in the three required fields.**

- `name` identifies the monitor and must be unique within the plugin.
- `command` is the shell command, which runs as a persistent background process in the session working directory.
- `description` is a short summary that appears in the task panel and in notification summaries.

Each entry is a strict object, and `when` is its only optional field.

**3. Decide when it starts.** With `"always"`, the default, the monitor starts at session start and on plugin reload. With `"on-skill-invoke:<skill>"`, it waits until the named skill first runs.

This manifest fragment holds the monitor back until the first run of the `deploy` skill:

```json
{
  "experimental": {
    "monitors": [
      {
        "name": "deploy-status",
        "command": "\"${CLAUDE_PLUGIN_ROOT}\"/scripts/poll-deploy.sh",
        "description": "Deployment status changes",
        "when": "on-skill-invoke:deploy"
      }
    ]
  }
}
```

**4. Keep user configuration out of the command.** The form `${user_config.*}` substitutes values that a user entered for the plugin, and a monitor `command` can't reference it. A monitor that does so fails with an error instead of running, because the shell would re-parse the substituted value.